Hiroshi, a freelance data consultant, has traced a client's recurring pipeline failure while chatting with Claude. He wants to write the problem down as something the client's team can follow up on and attach a relevant link to it. He asks himself whether the connection to Dagster+ handles that too.

Dagster+ MCP, the Claude marketplace plugin for investigating and acting in a Dagster+ deployment, includes two tools for issues:

```
create_issue
add_link_to_issue
```

The first, `create_issue`, is for creating an issue, and the second, `add_link_to_issue`, is for adding a link to one. They are the only tools on the plugin's listing with "issue" in their names. They sit beside the tools for runs, assets, metrics and alert policies, so Hiroshi can go from reading logs to recording the issue within one conversation.